**Branching a message thread into two**

To try two different follow-ups from the same conversation, copy the SDK helper for Claude API message threads (a beta in which later turns send only new messages). The copy takes over the fields, request options and conversation without contacting the API. Its opening turn uploads everything again as a create request, after which it and the original thread proceed separately. Ruby makes the copy with `thread.fork`, PHP with `$thread->fork()`, C# and Go with `thread.Fork()`, and Python, TypeScript and Java with `thread.fork()`.